An incident response bot pulls outage tickets through Anthropic's MCP connector. The tickets contain links to vendor status pages, but `claude-opus-5-6` gets an error whenever it tries to open one of them.

The web fetch tool in the Claude Messages API opens only URLs that came from an allowed source. Among server-side tools, just two qualify: web search and web fetch itself. Results from other server-side tools, such as the MCP connector, code execution, or tool search, don't make a URL fetchable.

Two other sources remain available by default. The developer can put the status page link in a user message, or return it from a client-side tool, which is a tool that the application runs and whose result it sends back. A link that also turns up in an earlier web search or web fetch result becomes fetchable too.